Code that reads the result of a Zoom Server-to-Server OAuth token request handles JSON. The sample values are 3600 for `expires_in`, `bearer` for `token_type`, and a space-separated list for `scope`, next to the `access_token` itself.

```json
{
  "access_token": "eyJhbGciOiJIUzI1NiJ9...",
  "token_type": "bearer",
  "expires_in": 3600,
  "scope": "meeting:read meeting:write user:read"
}
```

These values come from the example token response in `build-zoom-rest-api-app`, the Zoom REST API skill of the Zoom plugin in Anthropic's knowledge-work-plugins repository.